**The macOS pointer file in the Zoom plugin**

Anthropic's knowledge-work-plugins repository on GitHub has a folder named `partner-built`, and one of the plugins in it is the Zoom plugin, a Claude plugin for planning, building, and debugging Zoom integrations. The plugin is designed to route into the right Zoom references without making the user read the whole doc tree first. One of its routing files covers the Zoom Meeting SDK on macOS.

That file is titled "Meeting SDK (macOS) Pointers" and sits at `skills/meeting-sdk/references/macos.md` inside the plugin. It describes itself as a "Stable pointer for macOS Meeting SDK questions." It is a short file that sends Claude on to other documents, and under the heading "Start here" it gives a single entry, `../macos/SKILL.md`, written as a path relative to the pointer file.

The file also records three questions that commonly come up about the macOS Meeting SDK:

- "How do I choose default UI vs custom UI?"
- "How do I handle start/join flows with host privileges?"
- "Which service/controller delegates must be registered first?"

The first concerns the choice of user interface, the second concerns starting or joining a meeting when host privileges are involved, and the third concerns the order in which delegates are registered.

A second destination serves a narrower purpose. For API discovery and for upgrade drift checks, the pointer file names `../macos/references/macos-reference-map.md`. The two linked documents therefore have different jobs: `../macos/SKILL.md` is the starting point for macOS Meeting SDK questions, and the reference map is the one to use for finding APIs and checking for drift across upgrades.